`CreateZoomVideoSDKObj()` returns the root singleton of the Zoom Video SDK on Windows, an `IZoomVideoSDK*`:

```cpp
IZoomVideoSDK* sdk = CreateZoomVideoSDKObj();
```

The Zoom plugin's Windows guide "SDK Architecture Pattern" describes the SDK as a tree of singleton objects with this one at the top. Helpers, the session and users are all reached by walking down from `sdk`. The guide's key insight is that a developer does not construct these objects but navigates to them.